**Added Docker Compose host: prerequisites and what not to run**

An added host is a Docker Compose host that joins an existing Claude Enterprise MCP tunnel after the first host, the one set up first. It must meet the Docker Compose prerequisites, including its IP allowlist entry and outbound connections. Don't run setup on it, and don't schedule certificate renewal there. It uses the server certificate and certificate authority of the first host.